An operator of self-hosted Claude Managed Agents who wants to control which sites agents read has to pick one approach, since an allow list and a block list can't be used together. Permitting only a chosen set of domains, subdomains included, is the job of `web_tools.allowed_domains`. Shutting out specific named domains is the job of `web_tools.blocked_domains`. Whichever is chosen applies to every agent on that server.